Recommended fixes from risk detection, which flags risky sessions in self-hosted Claude Managed Agents, point to where the change is made. Examples:

| Location | Fix |
| --- | --- |
| Agent | Turn off unneeded tools or change a tool's permission |
| Vault | Move a secret into a vault or replace it |
| Memory store | Edit or remove a memory |

Under **Fix with Claude Code**, **Open in** sends a prompt to Claude Code in the terminal or to Claude Desktop. It asks Claude Code to confirm the finding (the risky act), propose the smallest change, and wait for your approval. Fixes that change a memory or pause an agent have no prompt.